**Q: Before I let Claude loose on our repo through GitHub Actions, I'd like to know what it can actually do with git. Could it merge something or rewrite history?**

A: In the Claude Code GitHub Action (anthropics/claude-code-action), Claude's git work is limited to creating and pushing commits. It does not merge branches, rebase, force push or carry out other destructive git operations.

The action's FAQ lists two rules that Claude is configured with. First, it never pushes to branches other than where it was invoked, meaning either its own branch or the PR branch. Second, it never force pushes or performs destructive operations.